`@ag-ui/claude-managed-agents` is the upstream npm package that performs the translation between Claude Managed Agents and AG-UI in the CopilotKit finance assistant quickstart. Claude Managed Agents are agents that Anthropic runs, with server-side sessions, sandboxed tools and an event stream that an app consumes. The quickstart lives at `managed-agents/copilot-kit-ag-ui` in the `anthropics/claude-quickstarts` repository and is a chat app in which a managed agent acts as a personal finance assistant.